A Claude Tag gateway is most useful when the model can find out at runtime what sits behind it and how to use it. An OpenAPI spec is one valid way to provide that, according to the README of the Claude Tag gateway sample. The sample itself takes an equally valid approach: a route that lists the services allowed for the calling agent's principal. The agent learns of it from the custom instructions of the scope whose bundle contains the gateway, where an admin names the gateway and this discovery route, `GET /list-services`.